Editing a workspace's permitted and fallback inference geographies by hand takes four steps in the Claude Console, and it may need an organization admin if your role leaves the menus disabled or hidden. First, reach the **Data residency** page, or that section of **Data controls** if that page loads. Second, select the workspace from the dropdown next to the heading. Third, set **Allowed** and **Default** beneath **Inference geo**. Fourth, press **Save** and then **Confirm**. The page's address is `platform.claude.com/data-controls/residency`.